Cutting off Claude's access to books kept in Orla is possible at any moment, and the control for it is on the Agents screen inside Orla. While the access lasts, it does not use up an agent seat in the user's plan. Orla states both points in the Claude marketplace listing for its connector, which opens those books for reading and light bookkeeping.